**I'm not technical and I'm curious what a senior person actually does with Claude Cowork all day. Did anyone at Quantium say how they use it, and whether their clients want it?**

Justin Spratt, Executive, AI Partnerships at Quantium, did. Cowork gives Claude access to local files so it can complete tasks autonomously, aimed at non-technical knowledge work. Spratt told Anthropic he used it himself for three things: research summaries, automated data flows, and a pass across his inbox to flag what he was missing. "It means I drop fewer balls," he said. On client interest, he described the demand for Cowork as enormous and said every CIO and CISO that Quantium talked to was asking about it.